# Who Is in Control? The Three Primitives of an MCP Server

A server built on the Model Context Protocol (MCP) has three core building blocks, called primitives: tools, resources and prompts. They are told apart by one question: who controls each one? Three parties take part in an MCP application, namely the model (Claude), the application code and the person using the application, and each party controls one primitive.

**Tools belong to the model.** A tool is a function that Claude can call. Control rests entirely with Claude: it decides when a call is needed, and it uses the result directly to accomplish the task at hand. For this reason tools are described as model-controlled.

**Resources belong to the application.** A resource supplies data, and the application code determines both when that data is fetched and what is done with it. Two purposes are typical. The app may use the data in its user interface, or it may add the data to a conversation as context. Resources are therefore app-controlled.

**Prompts belong to the user.** A prompt is a predefined workflow that runs when a user chooses to run it. The trigger is an interaction with the interface, such as clicking a button, selecting an item from a menu or entering a slash command. Prompts are user-controlled.

| Primitive | Controlled by | What the controller decides |
|---|---|---|
| Tools | Claude | When to call the function |
| Resources | Application code | When to fetch the data and how to use it |
| Prompts | The user | When to run the workflow |